**With a prompt hook on `Stop` in Claude Code, what happens if the model says the condition isn't met, and what if it can never be met?**

A prompt-based hook (`type: "prompt"`) has a Claude model return a JSON decision. On `Stop` and `SubagentStop`, a response of `"ok": false` sends the `reason` back to Claude, which keeps working:

```json
{"ok": false, "reason": "what remains to be done"}
```

There is one exception for your second case. The response can also set `"impossible": true`, which marks the condition as one that can never be satisfied. Claude Code then allows the stop and the turn ends, even though `"ok"` is `false`. This field belongs to prompt hooks, and agent hooks (`type: "agent"`, experimental) don't support it.